An MCP client span is what Claude API tracing records for each request or notification the API sends to your MCP servers, such as `initialize`, `tools/list`, and `tools/call`. These spans have been available since December 15, 2026, both on the Messages API and in Claude Managed Agents sessions. The `traceparent` that your server receives references the MCP client span.